**Q: Does the Claude Go SDK's `mcp.ToMessage` validate roles? A teammate says it just passes them through.**

Your teammate is describing v1, which copied any role into the resulting message. In v2 of the Go SDK, the version that sends API version `2026-10-21`, `mcp.ToMessage` accepts only `user` and `assistant`. For any other role it returns an `*mcp.UnsupportedValueError`.

That includes `system`. Even though the v2 `MessageParam` union has an `OfSystem` field for system messages, `system` is neither of the two roles that this function converts. When you upgrade, review each call to `mcp.ToMessage` and make sure the error is handled, since input that converted without complaint in v1 can now fail. If other roles can appear in your input, filter them out before the call or handle `*mcp.UnsupportedValueError` explicitly.